The `phone_call_log` family of Zoom classic OAuth scopes has five members in the classic OAuth scopes reference of the Zoom plugin (anthropics/knowledge-work-plugins): `phone_call_log:master`, `phone_call_log:read`, `phone_call_log:read:admin`, `phone_call_log:write` and `phone_call_log:write:admin`. Each one governs access to Zoom Phone call logs or call history, and the reference gives every scope a short description and a list of associated APIs.